**Q: My understanding is that a distributed Claude Code command should come with reasonable defaults and let people change them either per call or in a config file. Have I got that right?**

Yes. The marketplace guide in the plugin-dev plugin's command-development skill recommends sensible defaults written with shell default expansion, where the value after `:-` is the fallback: `${FORMAT:-json}`, `${OUTPUT:-stdout}` and `${VERBOSE:-false}`. Its template offers two ways to override them. One is passing arguments:

```
/command --format yaml --output file.txt --verbose
```

The other is setting values in the YAML frontmatter of `.claude/plugin-name.local.md`:

```yaml
---
format: yaml
output: custom.txt
verbose: true
---
```